Every Monday, a postdoc named Ikechukwu skims journal listings for new papers in his field. Each time he opens Claude, he retypes the same paragraph about his project, and when a new model appears he has no way to tell whether it helps him. The Claude Academy course AI Fluency for Scientists (beta) has learners build one thing for each of these chores. The first is a workspace where Claude already knows their research, so they stop explaining it. The second is an agent that finds the new papers in their field and reports to them every week. The third is a five-task benchmark that shows whether a new model is better at their own work. Ikechukwu would finish the course with all three set up for his project.